**Q: What does a report from the Operations plugin's `/status-report` command look like, top to bottom?**

The status-report skill in Anthropic's Operations plugin uses a Markdown template. It opens with a title that names the project or team and the period, followed by a line for the author and date:

```markdown
## Status Report: [Project/Team] — [Period]
**Author:** [Name] | **Date:** [Date]
```

Eight sections come after that, in this order: Executive Summary, Overall Status, Key Metrics, Accomplishments This Period, In Progress, Risks and Issues, Decisions Needed, and Next Period Priorities. The summary and the overall status therefore sit at the top, and the report closes with a numbered list of priorities for the coming period.